Adding evals and hillclimbing an agent against them do not stop when production shadow mode begins, the stage in which the agent runs beside the people who currently do the work. Anthropic's forward deployed engineers acknowledge this overlap but still find a starting order useful: prototype first, then evals defining good results, then hillclimbing, production setup, and shadow mode. Those five steps typically form Phase 3 of their playbook, named Build, evaluate, and prove it in production.